**Passed checks for Zoom's C++/CLI bridge on Windows**

All 80+ delegate callbacks are implemented, in a class named `SimpleNativeHandler`, which is one of six checks passed in the Zoom plugin's Windows Video SDK review. The others are `gcroot<T^>` usage that prevents GC collection, proper C++/CLI cleanup through a finalizer and a destructor, error handling with status messages for all operations, and preview cleanup in `StopVideoPreview`, which releases its handler. The guide also approves of `LockBits` for YUV conversion, describing it as "100x faster than SetPixel". These results, from "UI Integration Guide for Zoom Video SDK Windows", belong to the C++/CLI wrapper, ZoomVideoSDK.Wrapper.